A lab manager watches an agent work through an inventory reconciliation and notices that it started from last quarter's spreadsheet. She wants it to halt and hand control back to her, and the engineer who built the tool needs to know what the call returns when she clicks the button.

For a Managed Agents session on Amazon Bedrock, the engineer posts a `user.interrupt` event to the beta Send Events endpoint, `POST /anthropic/v1/sessions/{session_id}/events`. The response's `data` array lists it as a `BetaManagedAgentsBedrockUserInterruptEvent`, the interrupt event that pauses agent execution and gives control back to the user.

Interrupts also differ from other events in one respect. A send request normally tries to start the session's sandbox when none is running, but a request containing nothing except `user.interrupt` events makes no such attempt.